**What the hill-climb report builder reads and writes**

The report builder for `/claude-api hillclimb` consumes files that each round of the eval loop has already left in the flow directory, `.claude/hillclimb/<flow>/`:

```
summary.json
results.jsonl
traces/
change.*
```

No additional artifact has to be produced before a build. On the output side, the claude-api skill's two builders, the full viewer `build-report.mjs` and the fallback `build-report-lite.mjs`, each write `trajectory/scores.tsv` in addition to their report.